To define tools for Claude is to do three things on Claude Platform: specify each tool's schema, write an effective description of it, and control when Claude calls it. Definition comes ahead of execution. With the SDK tool runner, which is in beta, a developer first defines tools using the SDK helpers and then has the runner run them. In the Python SDK, the `@beta_tool` decorator defines a tool with type hints and a docstring.